**Would moving to bedrock-runtime unlock agent tracing?**

*We use Claude on Amazon Bedrock and want OpenTelemetry spans for Managed Agents. Someone on the team suggested switching to the bedrock-runtime option. Worth trying?*

That switch won't add it. Amazon Bedrock and Amazon Bedrock (bedrock-runtime) list the same APIs for OpenTelemetry, the vendor-neutral tracing standard: each has the Messages API as "Available" on all models, and neither lists Managed Agents. Moving in either direction leaves the set of traceable APIs as it was, with Messages API tracing available on both sides.

The platforms that list Managed Agents tracing are the Claude API, Claude Platform on AWS and Claude Models on Google Cloud (Anthropic managed). Of those, Claude Platform on AWS is the one on AWS.